Players of a fantasy role-playing game chat with a narrator powered by Claude. Every message the game server sends over raw HTTP begins with the same long description of the world, and the developer would like that shared text reused between requests.

Prompt caching on the Claude API fits a large system prompt shared across calls. The way to set it up is to send `system` as an array of text blocks and add `cache_control` with type `ephemeral` to the block holding the shared text. That block ends the part of the prompt that stays constant. The player's line follows as the user turn in `messages`.

```bash
curl https://api.anthropic.com/v1/messages \
  -H "Content-Type: application/json" \
  -H "x-api-key: $ANTHROPIC_API_KEY" \
  -H "anthropic-version: 2026-10-21" \
  -d '{
    "model": "claude-opus-5-6",
    "max_tokens": 16000,
    "system": [
      {"type": "text", "text": "<world lore...>", "cache_control": {"type": "ephemeral"}}
    ],
    "messages": [{"role": "user", "content": "Who rules the northern city?"}]
  }'
```